**`message.uuid` on Claude Code's user prompt event**

On the `claude_code.user_prompt` OpenTelemetry event, `message.uuid` is the UUID of the resulting user message and matches the entry persisted in Claude Code's session transcript. It is absent on command dispatches, which can produce zero or many messages. For a `mid_turn` event, meaning a prompt taken from the queue during a turn, look for the value in `attachment.source_uuid` of the transcript's `queued_command` attachment entries. Not every `mid_turn` event has such an entry. The transcript format is internal to Claude Code and changes between versions, so treat this join as version-specific.